Writing the current time into the header of a system prompt leaves the rest of a Claude API request uncacheable. The timestamp is volatile and sits ahead of the stable text, so the prefix differs before any later `cache_control` breakpoint is reached, and the markers can't compensate. The prompt caching rule being broken concerns physical position: in the rendered prompt, what stays the same must come before what varies.